**Briefing: Brex's reported results with Claude in Amazon Bedrock**

*The company.* Brex is a North American financial services company whose platform brings together global corporate cards, spend management, banking and travel. Anthropic's customer case study describes how Brex builds AI directly into its core products using Claude in Amazon Bedrock, with Amazon Web Services (AWS) as the partner.

*The approach.* Brex chose to rebuild its platform around AI instead of attaching AI features to workflows it already had. Tim Foster, an Engineering Manager at Brex, said the team went through every touchpoint: the employee who submits an expense, the manager who approves it, the finance team that audits it, and the optimization of the overall process.

*The results, as the case study reports them.*

- Automation: Claude helps Brex automate 75% of expense transactions.
- Time: automation saves customers 169,000 hours per month on expenses and accounting.
- Salary cost: customers collectively save $56.5 million annually. For one finance team, auto-generated receipts and documentation save an average of $21,500 in salary costs and 204 hours per year.
- Compliance: Brex customers reach a 94% expense compliance rate, while the industry standard sits at around 70%.

*What drives the compliance figure.* The case study attributes it to AI-driven anomaly detection, which reviews 100% of transactions and identifies out-of-policy spend at the level of individual line items.